The prompt in the Claude Code Action documentation sync example tells Claude that the pull request modifies API endpoints and lists four tasks. Claude is to review the changes in `src/api` and `src/routes`, document new or changed endpoints in `API.md`, update the OpenAPI spec if needed, and refresh example requests and responses. It is also told to use standard REST API documentation format and to commit its updates to the PR branch.

```text
1. Review the API changes in src/api and src/routes
2. Update API.md to document any new or changed endpoints
3. Ensure OpenAPI spec is updated if needed
4. Update example requests/responses
```